**Q: Smallest valid config for an `anthropic_beta_telemetry_destination`? And what's optional?**

In the Anthropic Terraform provider, this OpenTelemetry destination resource requires two arguments: `endpoint_url` and `workspaces`. A minimal block, with an example URL, looks like this:

```terraform
resource "anthropic_beta_telemetry_destination" "example_beta_telemetry_destination" {
  endpoint_url = "https://gateway.example.com"
  workspaces   = { all = {} }
}
```

Five arguments are optional: `betas`, `display_name`, `headers_wo`, `headers_wo_version` and `traces`. The `display_name` argument is a human-readable name for the destination, from 1 to 255 characters long. The `traces` argument holds the settings for the traces that the destination receives, and when you leave it out, as the block above does, every trace setting takes its default.